A real estate agent in Chicago had subscribed to Claude Pro on her iPhone and paid through the App Store. When an email told her she had won four months of the Max plan for referring new users, she expected the upgrade to land on top of her existing subscription. Winners of the Claude 4 Invite Contest who subscribed through iOS had an extra step. They needed to cancel their App Store subscription first, so that Anthropic could apply the free month credits. She also had to follow the claim instructions in the notification email and respond with the requested information within 72 hours. After the four months expired, she would be put back on the subscription or plan she had held before winning.